Warehouse staff at a bookstore chain report stock problems in one Slack channel, and the developer wants Claude active there with standing guidance kept in a file. Claude Tag (Claude in Slack, a beta API for Claude Enterprise organizations only) can be configured through Anthropic's Terraform provider. Slack's own IDs go in `slack`, and the behavior goes in `settings`:

```hcl
resource "anthropic_beta_claude_tag_slack_channel" "incidents" {
  slack = {
    workspace_id = "T01ABCD2EFG"
    channel_id   = "C0123456789"
  }

  settings = {
    enabled = true

    instructions = <<-EOT
      Reply in the thread of the stock report.
      Name the affected store first, then the next step.
    EOT
  }
}
```

Running `terraform apply` turns Claude on in the channel and stores the instructions. The `<<-EOT ... EOT` heredoc holds multi-line text. If the channel was already set up in Claude Tag, this first apply clears stored settings that `settings` omits, and they can't be restored.